Strategic acquirers in the buyer-list skill of the anthropics/financial-services Investment Banking plugin fall into four categories: direct competitors, adjacent players, vertical integrators and platform builders. Direct competitors are companies in the same space as the target that would gain market share, and their rationale is revenue synergies, eliminating a competitor and scale. Adjacent players operate in adjacent markets and could expand into the target's space, with product extension, cross-sell and new market entry as their rationale.